A junior analyst has been handed a company that makes warehouse robots and cannot decide where its business area begins and ends. Before comparing it with anything, she needs a method for studying the field it sits in.

The initiating-coverage skill, part of the equity-research plugin in Anthropic's financial-services GitHub repository, sets one out. Step 5 (Industry Analysis) of Task 1 (Company Research) has four parts:

1. Define the industry.
2. Size the market.
3. Research growth drivers.
4. Understand industry structure.

Her boundary problem belongs to the first part. Defining the industry covers three things: its industry classification (NAICS/SIC), its scope and boundaries, and the related or adjacent industries. The research document that Task 1 produces later has an Industry Overview of 800-1,200 words, which includes industry definition and scope.